**Claude says a question cancelled the job**

When Claude tells you that a long server-run job was cancelled by the question it asked, restart that job in an interactive Claude Code terminal session. The advice holds whichever session or chat gave the report. Three places offer no way to reply: recurring work scheduled from Cowork or a chat, Claude Code cloud scheduled tasks, and the **Cowork** option. The jobs concerned are MCP tasks, which a Model Context Protocol (MCP) server runs itself.